**Timeline of the stale `agent_state.json` bug in the long-horizon coding agent demo**

LEARNINGS.md, in the archived repository anthropics/riv2025-long-horizon-coding-agent-demo (built for AWS re:Invent 2025), describes how one session's leftover state file ended the next session early. The file lives on EFS, the storage at `/app/workspace/agent-runtime`. The script `claude_code.py` runs as a subprocess, watched by an outer loop in `bedrock_entrypoint.py`.

1. **A session ends normally.** To signal completion, `claude_code.py` writes `desired_state: "pause"` to `generated-app/agent_state.json`.
2. **The file outlasts the session.** EFS persists across container restarts, and `git pull` leaves untracked files in place. Running `make reset` does not clear EFS either, since it deletes only the git branch, SSM parameters and S3 buckets.
3. **The re-run stalls.** The new subprocess found the old state, entered `_handle_pause_mode()` and blocked.
4. **The issue is released.** After its 5-second startup delay, the outer loop read "pause" and called `release_github_issue()`, marking the issue `agent-complete`. About 7 seconds had passed.
5. **A first fix is attempted.** `_set_agent_desired_state("continuous")` was called before the subprocess started. The function updates the file only if it exists, and it is a no-op when the file is absent, as on fresh EFS or a first-ever run.
6. **The applied fix deletes the file.** `bedrock_entrypoint.py` now removes it before starting the background thread, for fresh sessions only:

```python
if not resume_session:
    for stale_path in [
        AGENT_RUNTIME_DIR / "generated-app" / "agent_state.json",
        AGENT_RUNTIME_DIR / "agent_state.json",
    ]:
        if stale_path.exists():
            stale_path.unlink()
            print(f"🧹 Removed stale agent_state.json at {stale_path}")
```

Finding no state file, `claude_code.py` creates a new one with `desired_state: "continuous"` on startup.